**Batch results do not follow submission order**

Suppose a batch sent to the Claude Message Batches API lists "Summarize Hamlet" first and "Summarize Macbeth" second. The Macbeth result may come back first, because no ordering is promised. Pairing by position could therefore attach an answer to the wrong prompt. The reliable link is the label set on each request and repeated on its result, `custom_id`, read here with the Claude API Rust SDK:

```rust
let mut results = batches.results(&batch.id).await?;
while let Some(line) = results.try_next().await? {
    let id = line.custom_id; // "request-1" or "request-2"
}
```